**Q: My first `/eval-builder` run in Claude Code only used three buggy PRs. Is that enough to start trying out review rules?**

Not yet. The first test set, meaning the past pull requests that `/code-review` gets run against, starts with up to three that introduced a bug plus similar healthy ones with no known bug. Before you test a `REVIEW.md` rule, ask Claude to add more. The target is at least 20 bug-introducing pull requests and as many healthy ones, which makes your scores steady enough to compare.

Building the set counts toward your usage, as does running the eval. `/eval-builder` is in public beta and needs a Claude subscription (API keys aren't supported) and Claude Code v2.1.346 or later.